**One property listing, three kinds of know-how**

A real estate platform wants Claude to prepare listing packages. Each package requires checking the property data against agency rules, building a price comparison spreadsheet and producing a brochure. The developer's single giant instruction block has become hard to maintain.

Agent Skills, packages of instructions and resources that Claude uses automatically when relevant, offer three key benefits here:

- **Specialization:** Skills tailor Claude's capabilities for domain-specific tasks. A custom Skill can hold the agency's listing rules.
- **Less repetition:** A Skill is created once and used automatically, so the rules aren't restated for each property.
- **Composition:** Several Skills combine for complex, multistep tasks.

The developer splits the block by job. The custom rules Skill covers the data check, and Anthropic's pre-built Excel and PDF Skills cover the spreadsheet and the brochure.